**`zoom/meetingsdk-headless-linux-sample` and `zoom/meetingsdk-linux-raw-recording-sample`**

`zoom/meetingsdk-headless-linux-sample` is the official headless bot sample with Docker for the Zoom Meeting SDK for Linux, where headless means joining meetings without a UI. `zoom/meetingsdk-linux-raw-recording-sample` is a sample for raw audio/video access. Both are hosted in Zoom's GitHub organization, and they are the two sample repositories that the Zoom plugin's Linux Meeting SDK guide points readers to.